**Where to paste the `enterprise_` code**

The `enterprise_` code is the Claude Tag pairing code that links a Slack Enterprise Grid to a Claude organization, and it has two entry points. During setup, it goes into the **Paste the pairing code** field on the setup page. After setup, click **Connect new** under **Connected workspaces** on the **Slack** page and paste it into the dialog. If an already paired workspace belongs to a Grid that is unpaired, the list also shows an **Enterprise Grid** row with the status **Not connected**, and **Connect** on that row opens the same dialog.